**Q: Which region does a Message Batch request run in if I don't say anything? Can I choose?**

You can choose with `inference_geo`. This optional parameter goes in the `params` of an individual request sent to `POST /v1/messages/batches`, and it specifies the geographic region for inference processing. It takes a string or null.

When `inference_geo` is not specified, the request uses the workspace's `default_inference_geo`. If the workspace default is already the region you want, you can omit the parameter. Since it lives in `params`, you set it on each request of the Message Batch that should name its region explicitly.